**An empty run list with status 200**

A developer who lists Managed Agents deployment runs through the Claude API's beta endpoint `GET /v1/deployment_runs` and receives a 200 response with no records may have filtered by a deployment that does not exist, since that case returns empty data instead of failing. A mistyped ID therefore gives no error signal. The filter involved is the optional `deployment_id` query parameter, which restricts results to a single deployment. Dropping it from the request lists runs across all deployments in the workspace.